**Troubleshooting: Problems After Moving the `anthropic` Python SDK to 1.x**

These entries cover projects that use the `anthropic` package to call the Claude API and have started upgrading from 0.x.

**The 1.x requirement cannot be installed.** Check first that the release being asked for exists. Run `pip index versions anthropic`, or fetch `curl -s https://pypi.org/pypi/anthropic/json` and read the `releases` keys, then target the newest 1.x shown. Check the interpreter next: 1.x requires Python 3.10 or newer, so a Python 3.9 environment is below the minimum.

**A name that worked on 0.x is missing.** Version 1.x dropped API surface that had long been deprecated, so code that still used it needs editing. The `MIGRATION.md` file in the SDK repository is the authoritative list of changes and the place to confirm a removal.

**HTTP mocks or tracing no longer see SDK traffic.** The SDK's HTTP layer changed from `httpx` to `httpx2`, a maintained fork of that library. Mocking tools such as `respx` or `pytest_httpx`, and instrumentation such as `HTTPXClientInstrumentor`, patch `httpx`. They can silently stop seeing the requests that 1.x sends, so search the project for them by name.

**It is unclear how many call sites are left.** Run `pyright` or `mypy` with 1.x installed. The order matters, since the type checker flags the required edits once the new version is present. It catches nearly all of them, and almost all are mechanical fixes. Use the output as a cross-check against your own search of the code, since a few required edits fall outside what it reports.